At a pet insurance company, Mei's design system team spends Fridays marking up other people's finished work: a sales deck in the wrong typeface, a support macro in the wrong tone, a product screen with off-scale headings. Only the designers have the brand command that would have caught these.

That command is /on-brand, a skill built in Claude Cowork from the company's brand docs. It carries the tokens, the type scale, the voice rules and the refusal list, meaning the off-brand patterns that it turns down. Mei should share it workspace-wide. Marketing, product, sales and support then all generate from the same system, and her team stops policing the brand after the fact.